**Q: How should I split up my prompt eval code for Claude? Right now it's one giant Python loop.**

The example evaluation pipeline in the Claude Academy course "Claude with Amazon Bedrock" uses three Python functions, each with a single responsibility:

- `run_prompt(test_case)` runs one prompt. It merges a test case into the prompt template, sends it to Claude and returns the output.
- `run_test_case(test_case)` runs and grades one test case. It calls `run_prompt`, assigns a score, and returns the output, the test case and the score.
- `run_eval(dataset)` processes the whole dataset. It calls `run_test_case` on each case and collects the results into one list.

With this split, the prompt template lives in `run_prompt`, grading happens in `run_test_case`, and the loop over the dataset stays in `run_eval`.